**Q: Any concrete numbers from a Nevis customer on time lost to data entry?**

Dodds Wealth, a customer of the wealth management AI platform Nevis, gave figures in Anthropic's case study. Michael Dodds, the firm's President and Financial Advisor, said: "Each of our advisors spends 1-2 hours each day managing data input into our CRM. Then each member of our ops team spends 2-3 hours each day inputting that information into our custodial platform." The same information is handled twice, first by advisors in the CRM (the customer relationship management system) and then by operations staff in the custodial platform. Dodds added: "Nevis is fixing that. It's a strategic step forward for our growth."